**What does putting an `ant apply` job in a GitHub environment buy me, and does it affect authentication?**

The environment gives you a gate on changes to your Claude API resources: protect it in GitHub with required reviewers and limit it to main.

```yaml
environment: agents-prod
permissions:
  id-token: write
  contents: write
```

It also shapes authentication through Workload Identity Federation, the keyless alternative to a stored API key. Because the job names an environment, the `sub` claim of its identity token becomes `repo:<owner>/<repo>:environment:agents-prod`, and your federation rule's `subject_prefix` must match that value.

The job also needs `contents: write` so it can push the updated `claude-lock.json`, the `ant` CLI's lockfile, and `id-token: write` to request the token.